A curriculum writer needs a meaningful next step for students who find the grade-level history task easy, and he is short of ideas about what counts.

The social studies reference in Anthropic's `k12-lesson-differentiation` skill tells Claude, in rule R7, that a real above-level extension requires at least one of four types:

- **New cognitive operation:** where at-level students source or describe, above-level students corroborate, evaluate or construct an argument (a "Bloom / Webb DOK shift").
- **Historiographic or disciplinary insight:** the task surfaces a scholarly debate, interpretive tension or methodological question, asking "how do we know" and not just "what happened."
- **Forward-standard preview:** a real analytical demand from the forward-progression standard, not just its vocabulary.
- **Open generative task:** the student produces something new, such as a historical argument, counterargument, civic proposal or map with a claim.

Meeting any one type satisfies the requirement, which exists so that the extension demands new disciplinary thinking.